**`Notification` and `MessageDisplay`**

`Notification` is the hook event that fires when Claude Code sends a notification. `MessageDisplay` is a separate event that fires while assistant message text is displayed. This `Notification` hook, placed in `~/.claude/settings.json`, raises a desktop alert on macOS with `osascript`:

```json
{
  "hooks": {
    "Notification": [
      {
        "matcher": "",
        "hooks": [
          {
            "type": "command",
            "command": "osascript -e 'display notification \"Claude Code needs your attention\" with title \"Claude Code\"'"
          }
        ]
      }
    ]
  }
}
```